Before a busy season, a craft brewery's developer adds three guards to a batch-planning agent on the Claude API: a token ceiling, a maximum number of calls and a deadline. The plan is to ship without testing, since guards seem harmless.

Each guard has a price. A signal is a count Claude can see: a task budget, a last-call message or the elapsed time. It creates pressure to finish, and that pressure can cost quality. A stop is enforced outside the model: `max_tokens`, a cap on calls per task or a task timeout. Every time a stop fires, it costs an answer.

For that reason, any token, call or time limit gets checked on the eval. The developer also sets each limit above what healthy tasks need, after counting how many recorded tasks it would have ended and how many of those were right.